Could an agent publish a package to a registry that was opened only so it could install from it? In a Claude Managed Agents (beta) cloud environment, the network settings allow that request, and they allow a `git push` to a permitted code host too. The request carries any credential the command provides. This follows from the environment granting access by host and not by operation, so an allowed host is open to writes as well as reads. Go's module services such as `proxy.golang.org` differ, accepting just some `GET` and `HEAD` requests.